A streaming integration on the Claude API does not have to give up streaming to use a feature with a configurable trigger that is offered under beta headers on supported models only. Those conditions still apply, so the team confirms model support and the beta headers, then sets the trigger config. The feature that fits this description is Compaction.